**Q: One of our GitHub repos is read-only for Claude in a Claude Tag Bundle, and we've decided Claude should be able to write to it. Can I just send the write list with that repo added?**

No, a move needs both lists. A Claude Tag Bundle has one list of GitHub repositories that it grants Claude write access to and another that it grants read-only access to. Update Bundle Repositories, a beta organization endpoint in the Claude API, changes them:

```
POST /v1/organizations/claude_tag/bundles/{bundle_id}/repositories
```

To move a repository from one list to the other, send both lists in the request. In your case, the write list includes the repository and the read-only list drops it. A move from write access to read-only access also requires both lists.